Ben Flusberg, Chief Data Officer at Cox Automotive, described the company's approach to AI in Anthropic's case study: "Driving value for our customers and for consumers is our North Star. We seek ways to improve processes using data and AI, and then we prove it out through rapid prototyping." The case study says that this focused experimentation allows Cox Automotive, a Claude customer, to move from successful pilots to broader implementations.